**Q: How do I look up which tags are on a project through the Claude API?**

Use the Get Project Tags endpoint, which is part of the Claude API's beta organization endpoints. Send a GET request to the project's tags path, with the project's ID in place of `{claude_project_id}`:

```
GET /v1/organizations/apps/projects/{claude_project_id}/tags
```

The endpoint retrieves that project's tags. Because the project is identified in the path, each call addresses one project. The same path also accepts POST, but that is a separate beta endpoint, Update Project Tags, which sets or removes tags. To read the tags, the method you want is GET.